# Team Convention: What We Send Once Stays as Sent

This convention applies to every service that calls Claude API models with preserved thinking. The API checks a replayed `thinking` block against the conversation before it, so content already sent is fixed and new information is appended.

## Reminders
*Don't* slip a text block into a user turn and strip it on the following request, and don't add one to an old turn afterwards. The API diagnoses these as `reminder_stripped`, `history_block_stripped` or `block_inserted` (kinds `blocks_removed` / `blocks_inserted`).

*Do* append a turn-scoped system message carrying `clear_at: "next_user_message"` after the tool results. That form needs its beta; services without the beta put a text block after the `tool_result` blocks. Either way, every earlier copy stays where it was.

*Exception:* on Claude Sonnet 5.5, neither form should be sent after every tool result.

## Mid-conversation system messages
*Don't* regenerate a `role: "system"` message in place or leave such messages out of the transcript store. A sub-agent transcript replayed without them is a typical case. The patterns are `system_block_rerendered` and `system_blocks_stripped`.

*Do* save them with the transcript and send them back verbatim.

## Attachments
*Don't* start an image or document as a `url` source with a plan to convert it later. Changing an earlier block away from `url` is an edit in its own right.

*Do* decide at the first request. Anything the conversation will refer to across turns goes out as a `file_id` or as base64 from the start.

## Review signals
Reviewers should flag regex strips of reminder tags, inject-then-strip helpers, and transcript stores that don't keep system messages.